Sofia designs the interface for a hotel's guest-services assistant. Guests see a single line of text while they wait, and she asks her developer for the earliest moment that line can say something true about what the assistant is doing.

With streaming on the Messages API, that moment is the arrival of `content_block_start` for a tool call. A tool call is a content block of type `tool_use`, and `content_block_start` is its first event. The tool's name is already in it, ahead of the input.

The developer should update the status line, meaning the one line of text the UI shows while the user waits, as soon as this event arrives. The text should use words the user understands. A tool named `lookup_project_status`, for instance, appears on screen as "Looking up project..." instead of as its raw identifier.